**`permission_prompt` notifications in Claude Agent SDK sessions**

`permission_prompt` is one of the notification types for which Claude Code runs the `Notification` hook in Claude Agent SDK sessions. It isn't sent the instant permission is requested: the hook runs once a permission request has waited about six seconds on your `canUseTool` callback. The behavior depends on the SDK version. It requires TypeScript Agent SDK v0.3.233 or later, or Python Agent SDK v0.2.139 or later.